**Q: To change the Node.js version in the Claude Code Base Action, I add it under `with:` like the other inputs, right?**

No, the version is not an input. The Claude Code Base Action (`anthropics/claude-code-base-action@beta`) uses the `NODE_VERSION` environment variable, which goes in the step's `env` block. It defaults to '18.x', and values such as '20.x' or '22.x' select other versions. The Node-related option that does belong under `with:` is `use_node_cache`, which defaults to `'false'` and enables Node.js dependency caching for projects with lock files.

```yaml
- name: Run Claude Code with Node.js 20
  uses: anthropics/claude-code-base-action@beta
  env:
    NODE_VERSION: "20.x"
  with:
    prompt: "Your prompt here"
    anthropic_api_key: ${{ secrets.ANTHROPIC_API_KEY }}
```